Recording of activity events on Claude Models on Google Cloud (Anthropic managed) happens only while a particular setting is on, and switching it on later brings nothing back from the period when it was off. The control sits in the Claude Console, on the Compliance page at `platform.claude.com/data-controls/compliance`, and it applies to the Anthropic organization created during account setup. Look there for the toggle labeled **Compliance API**.